**`aud_tenant` and the other claims a customer controls**

`aud_tenant` is the server operator's identifier for a customer's account, such as `acme-prod`, and it appears in a Claude Managed Agents workload authorization grant if the customer's credential includes one. The grant is a beta JWT that Anthropic sends to an authorization server. The customer sets two further claims. `scope` is the scope configured on the credential, if any. `nickname` is the agent's name truncated to 64 characters, and it might be absent. All three can therefore be missing from a grant.